**Replacing string matching on error text**

A developer at a sports streaming service handles failed Claude sign-outs by searching the error message for the word "owner." She wants a field that identifies the failure directly.

Errors from the beta Claude Enterprise Admin API endpoint `POST /v1/organizations/users/{user_id}/sign_out` use the standard Claude API error shape, with the specific code in `error.details.error_code`. An attempt to sign out the primary owner returns this 400 body:

```json
{
  "type": "error",
  "error": {
    "type": "invalid_request_error",
    "message": "...",
    "details": {
      "error_code": "cannot_sign_out_primary_owner"
    }
  },
  "request_id": "req_018EeWyXxfu5pfWkrYcMdjWG"
}
```

Here `error.type` gives the broader `invalid_request_error`, and `error.details.error_code` names the exact cause. Her handler can branch on that field, sending `cannot_sign_out_primary_owner` to a message for the primary owner and treating `organization_not_enrolled_in_beta` as a sign that the endpoint isn't available to the organization.